**What Changed for LG CNS's Customers: Deferred Migrations Become Roadmaps**

LG CNS is the IT services and digital transformation arm of LG Group. Its offering LG CNS Build Factory is a turn-key software development service, with Claude Code as its engine, that modernizes decades-old enterprise systems. The requests it receives include moving stored procedures of more than 10,000 lines to a modern database, rebuilding Oracle Forms screens in React, and retiring MiPlatform, proprietary UI technology that dominated Korean enterprise IT two decades ago and has reached end of service.

Such projects often never began. The engineers who understand these systems are scarce and the documentation is thin. Hyosup Bae, Director and Head of Build Center at LG CNS, described the customer's position this way: "modernization is clearly necessary, but cost, timeline, and quality risks make it difficult to initiate."

A Korean construction company's 20-year-old project management system tested the new approach. LG CNS rebuilt it between November 2025 and June 2026 at roughly 50% of the cost of a conventional rebuild, converting 2,888 of 2,913 APIs and moving 1,340 screens from MiPlatform to React.

Anthropic's case study of LG CNS does not treat speed as the main result. By its account, the most meaningful change for customers is that migrations they had put off for years are now realistic options. These projects are discussed as executable transformation roadmaps, no longer as open-ended risks. Bae reported the same shift from his own dealings with clients: "The most memorable customer reaction has been the realization that this is now possible."